The `switch` subcommand of the matter-workspace skill, in the privacy-legal plugin of Anthropic's claude-for-legal repository, sets the active matter. It takes a slug, the lowercase hyphenated name of a matter's folder:

```
/privacy-legal:matter-workspace switch <slug>
```

It works in three steps. First it confirms that `matters/<slug>/matter.md` exists, and if not, it offers `/privacy-legal:matter-workspace new <slug>`. Next it edits the `Active matter:` line in the practice-level CLAUDE.md, the plugin's practice profile, to read `Active matter: <slug>`. Finally it shows the matter.md summary so the user can confirm they are on the right matter.